Keeping documentation in step with a changing product is the purpose of "Automatic docs updates", a capability named in the Claude Marketplace listing for the documentation platform Mintlify. The work has three parts: a connection to the customer's code and its surrounding context, a draft of the doc updates once something changes, and a pull request opened for the customer's review. All three are carried out by Mintlify's always-on agent, which runs on Claude.